**Anthropic's use case form and the Marketplace subscription for Bedrock**

Anthropic's use case form is a one-time submission for an AWS account, made from the Model catalog in the Amazon Bedrock console. Until it is submitted, Bedrock requests sent through Claude apps gateway return `403 AccessDeniedException`. The same error occurs while the automatic AWS Marketplace subscription, which begins on the account's first invoke, is still being completed. If the form went in moments ago, or the account has never invoked a model before, wait a few minutes and retry. Missing ARNs in the task role's policy are a separate cause of this 403.